**A short glossary of tool use on Claude Platform**

*Tool use.* The ability of Claude to call functions, either ones that you write or ones that Anthropic supplies. It is how an application connects Claude to external tools and APIs.

*Function calling.* A second name for tool use. The two terms describe one feature.

*Tool description.* The text that says what a tool does. Claude weighs it against the user's request to determine when a call is warranted, and it expresses the call as structured output.

*Client tool.* A tool whose code executes in your application. Every user-defined tool belongs here, and so do `bash` and `text_editor`.

*Server tool.* A tool whose code executes on Anthropic's infrastructure. Examples are `web_search`, `web_fetch`, `code_execution` and `tool_search`. The place of execution is the primary difference between a server tool and a client tool.

*`stop_reason: "tool_use"`.* The value in a Messages API response that says Claude wants your application to run client tools.

*`tool_use` block.* One requested call inside such a response. It carries the tool's `name`, the arguments in `input`, and an `id`. A response may hold one of these blocks or several.

*`tool_result` block.* The block in which your application reports the output of a client tool back to Claude.

*Tool runner.* The SDK feature that executes your tools and returns their results to Claude automatically. Choose it when you would rather not write the exchange of `tool_use` and `tool_result` blocks by hand.

*MCP connector.* The Claude Platform feature for connecting to Model Context Protocol (MCP) servers. Developers who want to build an MCP client of their own can follow the Model Context Protocol guide at https://modelcontextprotocol.io/docs/develop/build-client.